**A preview whose final event never arrives**

An error or an interrupt can cut a model request short while a Managed Agents session (Claude API, beta) is streaming a preview. A client that saw `event_start` and is waiting for the complete, buffered event with the same id would then wait for something that does not come, since a request that ends early produces no such event. The signal to treat the open preview as finished is the terminal event of that model request, `span.model_request_end`.